Halfway through a launch checklist for a used-textbook exchange, a student developer considers deleting everything and starting over. He created a Claude Platform organization earlier in the same sitting, clicked **Refresh** on the linked cloud account in the Verification Portal, and got “No Claude Platform organization was found for this account”.

Starting over isn't the step for this message. Because the organization was created recently, the remedy is to let a few minutes pass and then click **Refresh** on the same linked cloud account again.

That advice is conditional on the organization being new. For more help, he can contact his Anthropic account team or Anthropic support, giving the organization's name, the account's ID, and the exact message.